The founder of a twelve-person design studio doubles as its admin. She has copied a private app token out of HubSpot and now cannot work out where to put it so that Claude can answer questions about deals in the studio's channels.

The token belongs in the HubSpot connector for Claude Tag, which she adds in these steps:

1. Go to **Organization settings > Claude Tag > Claude's connectors**.
2. Click **Add** and select **HubSpot**.
3. Fill in the connect form, putting the token in **Claude's private app token**. **Allowed websites** is preset to `api.hubapi.com`.
4. Click **Connect** to save the connector.

One check comes before step 4. The first credential added for a service from this tab is on in every workspace and channel as soon as it is saved, so she should look into where a new connector applies first if she wants narrower reach.